User profiles, a Claude API feature, serve organizations that put Claude in front of their own customers through a product or platform. Those customers are called end customers, and a profile lets Anthropic distinguish each one's API traffic from the rest of what the organization sends. Whether an organization needs the feature turns on who its requests are for. A company that is the sole user of its Claude access, with no customers using Claude through it, can go without user profiles.